A publisher of technical manuals generates very long translated volumes and currently stitches several responses together, because one response stops short of the full book. The developer wants a higher ceiling per request.

On the Message Batches API, a beta header raises the output limit to as much as 300k tokens:

```text
output-300k-2026-03-24
```

It applies to a specific set of models: Claude Opus 5.5, Claude Opus 5, Claude Sonnet 5.5, Claude Sonnet 5, Claude Haiku 5.5, Claude Opus 4.8, Claude Opus 4.7, Claude Opus 4.6, and Claude Sonnet 4.6. The larger limit is a batch feature in beta and is separate from the synchronous Messages API limit.

Claude Sonnet 5.6 does not appear among the supported models, and its stated maximum output is 128K tokens on the synchronous Messages API. For 300k-token responses, the publisher should choose a listed model such as Claude Sonnet 5.5.